**I'm new to this and writing onboarding notes for staff. With Claude Desktop on Bedrock Mantle, do they log in with an AWS account the first time, and how often do they log in again?**

They don't log in at all. With Claude Desktop on 3P using Amazon Bedrock Mantle, the first launch shows a welcome screen, and the user clicks its button to continue. Users are never prompted to sign in.

Mantle authenticates with a bearer token, which an administrator can place in the managed configuration as `inferenceBedrockBearerToken`. Re-authentication happens only when the administrator rotates the bearer token in the managed profile. Mantle has no in-app AWS sign-in or named-profile support; per-user IAM Identity Center authentication requires the standard Amazon Bedrock provider.